# Briefing: questions about the Verisk XactRestore plugin for Claude

**What data stands behind the plugin?**
Verisk XactRestore, the Claude marketplace plugin that connects Claude to Verisk's XactRestore for estimating, is powered by Xactware's pricing and material data.

**How many tools does it give Claude?**
There are 18 tools, meaning named operations available to Claude through the plugin. They cover jobs, projects, estimate rooms or areas, and construction line items, which are the individual entries of an estimate. One of the 18, GetCompany, covers company information.

**Which tools deal with jobs?**
Three tools carry the phrase RemodRestorationRoofing in their names. SearchRemodRestorationRoofingJobs is named for searching jobs. The other two begin with Get: GetRemodRestorationRoofingJobDetails is named for job details, and GetRemodRestorationRoofingOptionDetails for option details.

**Which tools deal with projects?**
Projects have two tools, SearchRemodRestorationProjects and CreateRemodRestorationProject. Their names omit the word Roofing, which all three job tools include. Of these five job and project tools, CreateRemodRestorationProject is the only one whose name starts with Create.

**How are the remaining tools divided?**
After the five job and project tools and GetCompany, 12 tools remain. Five of them handle estimate rooms or areas, and seven handle construction line items.

**What does the listing say the plugin is meant to achieve?**
The marketplace listing for Verisk XactRestore states its aim in one sentence: "Make estimating faster, more intuitive, and easier to review so teams spend less time wrestling with software and more time helping homeowners."